**`reclaim_older_than_ms` on Poll for Work**

`reclaim_older_than_ms` is an optional numeric query parameter accepted by Poll for Work (`GET /v1/environments/{environment_id}/work/poll`), the beta Claude API endpoint that long polls a self-hosted sandbox environment's work queue. It reclaims unacknowledged work items that are older than the number of milliseconds given. The minimum value is 1. If the parameter is omitted, the default of 5000 ms applies. The endpoint is called automatically by the pre-built environment worker in the SDKs and CLI, so direct invocation is unnecessary.